The recurrence search in the claude-for-manufacturing NCR (nonconformance report) contract looks for earlier records of the same problem. It runs when the NCR is written, not on request, because "the moment of detection is the only moment anyone is looking." The boolean `history_searched` is required. The `related_records` list is marked as a field that degrades rather than a required one, and each object in it gives the record's ref, its date, what matched and whether the fix held.